**Finding out why the Claude Meetings assistant left a meeting**

To learn why the Claude Meetings assistant dropped out of a call, list compliance activities with the Claude API's `GET /v1/compliance/activities` and look at records of type `meeting_assistant_updated` whose `action` equals `ended`. Those records alone carry the reason for leaving; a record with another action, such as `joined`, `paused` or `join_failed`, does not have it set. The reason is reported as `meeting_ended`, `meeting_idle`, `removed_by_host`, `asked_to_leave`, `stop_requested`, `participants_not_verified`, `notice_not_posted`, `service_ended` or `unspecified`, and the field that holds it is named `leave_cause`.